**We have some enormous matters in LawY with piles of documents. My understanding is that searching them through Claude isn't limited to exact word matches. Have I got that right?**

Yes. LawY's listing in the Claude marketplace says that document content is indexed for both keyword search and meaning-based search. Keyword search matches the words you supply, while meaning-based search looks for content by what it means, even where the wording differs. LawY says this indexing helps you find relevant information and work more efficiently across large matters, which is the situation you describe. In the LawY MCP server, the tool for searching documents is `search_granted_documents`.